Amazon Bedrock (bedrock-runtime) offers Resumable Messages in beta on the Messages API, through InvokeModel only and not in AWS GovCloud. With this feature, one assistant turn can pause and continue in a later request by means of a resumption token. Eleven models are listed:

- Claude Fable 5.2, Claude Fable 5.1, and Claude Fable 5
- Claude Mythos 5.2 and Claude Mythos 5.1
- Claude Opus 5.5, Claude Opus 5, and Claude Opus 4.8
- Claude Sonnet 5.5 and Claude Sonnet 5
- Claude Haiku 5.5